A test engineer named Pieter wants shorter replies from Claude Code but holds back. His job depends on reading complete failure output, and he fears a brief mode would boil a broken test run down to "some tests failed."

The Concise output style makes exceptions for that. It is a built-in set of session-wide instructions that has responses lead with the result and drop preamble, narration, and recaps. Claude still writes at full length in two cases. The first is anything Pieter asks for: a request for an explanation or more detail gets a full answer. The second is anything he needs in order to act safely: error reports, failing test output, security warnings, and confirmations for destructive actions keep their complete content.

To turn it on in the terminal, he runs `/config`, selects **Output style**, and picks Concise.